**Q: Quick check before I type it: with the Vercel plugin in Claude Code, `/deploy` goes to production, correct?**

Correct. In the Vercel plugin for Claude Code, running this command pushes your application to production:

```
/deploy
```

This is the command behind the one-command production deployments that the plugin's marketplace listing on claude.com names as a key feature. Since production is the stated target, run it when you intend the application to go there. If you would rather not type the slash command, saying "deploy my app to Vercel" in Claude Code also triggers the plugin's deployment capability.